The `caller` field on a client `tool_use` block names the `code_execution` block that made the call when programmatic tool calling is used on the Claude API. Such a call comes from code running in the `code_execution` tool, not from Claude directly. The code has started and is paused; your `tool_result` blocks resume it. Send a user message with only those blocks, and pass back the `id` from the response's `container` field. The `code_execution` result block appears once the code completes, possibly after more than one round of tool results.